**When a failed bulk file deletion is only partly audited**

A failed bulk deletion in a Claude project can name more files than the audit log records one by one. The Compliance API flags that shortfall with a dedicated activity. Comparing `requested_count` (how many files the request wanted deleted) with `audited_count` (how many got their own audit record) shows the size of the gap, and `claude_project_id` gives the project. This activity is a `ClaudeProjectFileBulkDeletionAuditTruncated` object with the type `claude_project_file_bulk_deletion_audit_truncated`.

```
GET /v1/compliance/activities?activity_types[]=claude_project_file_bulk_deletion_audit_truncated
```